# How Claude Code maps model aliases to model names

A model alias in Claude Code is a short name, such as `opus`, that selects a model without an exact version number. Four environment variables decide which model name stands behind each alias. Their values must be full model names, or the equivalent identifier for your API provider.

`ANTHROPIC_DEFAULT_OPUS_MODEL` names the model for `opus`, and `ANTHROPIC_DEFAULT_SONNET_MODEL` names the model for `sonnet`. The two variables also share the `opusplan` alias, a special mode that plans with one model and executes with another. While Plan Mode is active, `opusplan` runs on the model in the Opus variable. When Plan Mode is not active, it runs on the model in the Sonnet variable.

`ANTHROPIC_DEFAULT_HAIKU_MODEL` names the model for `haiku` or for background functionality. An older variable, `ANTHROPIC_SMALL_FAST_MODEL`, is deprecated in favor of it, so new configurations should use the Haiku variable.

`ANTHROPIC_DEFAULT_FABLE_MODEL` has two jobs. It names the model for `fable`, the alias meant for the hardest and longest-running tasks. It also supplies the model ID that Claude Code recognizes as a Fable model for automatic model fallback on third-party providers.

A fifth variable has a similar name and a different purpose. `ANTHROPIC_DEFAULT_MODEL` chooses the model that your sessions start on, and it is not one of the alias mappings.

This example uses IDs for Google Cloud's Agent Platform:

```bash
export ANTHROPIC_DEFAULT_OPUS_MODEL='claude-opus-4-8'
export ANTHROPIC_DEFAULT_SONNET_MODEL='claude-sonnet-5'
```

With these values, `opusplan` uses Opus 4.8 during Plan Mode and Sonnet 5 outside it.